Halfway through the month, the finance director of an online language school asks four things: are we on budget, what does each new student cost, is it getting better or worse, and which ads deserve the credit?

According to its Claude marketplace listing, the plugin Adspirer Marketing Analytics & Attribution answers questions of this kind in conversation, under the invitation "Ask what happened and why." It covers spend pacing against budget, which addresses the first question. It reports cost per acquisition by campaign for the second. Week-over-week and month-over-month trends handle the third, and for the fourth it identifies which channel actually drove the conversion.

The listing also includes blended ROAS, meaning return on ad spend combined across channels, so the director can look at paid advertising as a whole. The plugin only reads data while doing this.